**Why a parsed citation differs from a typed one**

Two mechanisms can attach a quotation to Claude's answer. In the first, a prompt asks Claude to cite its sources and the quotes come back as ordinary output. In the second, the Claude API's citations feature handles the job, and the mechanics explain why it is the better choice when references have to be trusted.

Work starts before Claude responds. The API breaks each citation-enabled document into chunks, which fix how small a citation can be. With sentence chunks, a reference may cover a single sentence or extend over consecutive ones to span a paragraph or more.

On the way out, the API parses citations into defined formats and pulls the quoted passage, called `cited_text`, directly from the document. That extraction is the reason citations are guaranteed to hold valid pointers to the documents you provided. Relevance improves as well: in Anthropic's evaluations, the feature was significantly more likely to cite the most relevant quotes than purely prompt-based approaches.

Billing differs too. Because `cited_text` isn't counted among output tokens, a team whose prompt requests verbatim quotes might see its costs drop after switching.

The change does affect client code. A cited response may arrive as several text blocks, and each block can pair one claim with a list of citations that point to specific places in the source documents. A renderer should walk through all the blocks and attach each list to the claim that it supports.